A price guide for secondhand cameras relies on a brittle scraper to look up model details online, plus glue code that talks to an outside inventory tool. Its maintainer wants an agent that handles both kinds of outside contact.

Claude Managed Agents, Anthropic's beta agent harness, has two ways to reach beyond the sandbox in which the agent works. Web search and fetch let Claude search the web and retrieve content from URLs, which replaces the scraper. MCP servers connect the agent to external tool providers, which suits the inventory tool if it is offered as an MCP server.

Both tools and MCP servers are part of the agent's definition, created once and referenced by ID across sessions. The maintainer can also narrow the web side: search and fetch may optionally be restricted to an allowlist or a blocklist of domains.